**Q: I assumed a Claude agent is something my program builds at runtime, like any other object. A reviewer asked why there's no `agents/` folder in my pull request. What is she expecting?**

She expects the agent to be defined as files. Agents and environments on the Claude API are relatively static resources, so defining, configuring and debugging them counts as control-plane work, which suits the Anthropic CLI, `ant`. The repository holds `agents/`, `environments/` and `claude-lock.json`, and one command syncs those files to the API:

```sh
ant apply
```

You can run it by hand or make it a CI step. Your program still has a runtime job: it creates sessions and handles their events through an SDK for every task.